**Q: I'm new to the Claude API's organization endpoints. If I create a Workspace and skip the data residency part entirely, where does my data live and where does inference run?**

Leaving `data_residency` out of a Create Workspace request (`POST /v1/organizations/workspaces`, beta organization API) gives the Workspace three default values, the same as if you had sent this:

```json
{
  "name": "Sandbox",
  "data_residency": {
    "workspace_geo": "us",
    "allowed_inference_geos": "unrestricted",
    "default_inference_geo": "global"
  }
}
```

`workspace_geo: "us"` is the geographic region for the Workspace's data storage. `allowed_inference_geos: "unrestricted"` permits all inference geos. `default_inference_geo: "global"` is the geo applied when an inference request omits the parameter. Storage therefore defaults to `"us"`, while the inference default is `"global"`.